A catalog clerk has a cooking pot listing with blank fields for size and material. The description mentions the size, but nothing mentions the material, and most pots like it are probably steel. She wants the blanks filled.

The catalog-listings skill, part of the merchant agent in Anthropic's anthropics/commerce-agents repository, tells Claude to take an attribute value only from the listing record or from what the operator (here, the clerk) said in the conversation. The size can be filled, because a value already elsewhere in the record may supply a missing attribute. The material cannot: the skill calls a value that is merely likely for the product type a fabrication. Claude is to leave that field blank or ask, one line per open field, and propose the rest of the fix without waiting for her answer.